**Q:** My script builds a prompt from a variable and hands it to Claude Code. Some runs end with `Error: Input contained only whitespace`. I thought any non-empty string would go through to the model. Doesn't it?

**A:** It doesn't. Claude Code rejects input that consists of nothing but whitespace, even though such a string isn't technically empty. Two messages cover this case: `Error: Input contained only whitespace` and `Blank prompt — the message was only whitespace, so nothing was sent to the model.` As the second one states, the blank message never reaches the model. On the runs that fail, inspect what your variable holds, and make sure that the prompt contains actual text before your script passes it to Claude Code.